**Keeping track as the company grows**

Felix leads operations at a firm where several departments have written their own custom instructions for Claude, called skills, and nobody knows which versions are current. In its November 19, 2025 article "How to create Skills: Key steps, limitations, and examples", Anthropic suggests a shared document repository of skill specifications, whatever the team size.

Smaller teams can use a template with name, description, instructions and version info. Medium to large teams are advised to establish a governance process:

- Designate skill owners for each domain (finance, legal, marketing).
- Maintain a central wiki or shared drive as the skill library.
- Include usage examples and common troubleshooting for each skill.
- Version skills and record changes in a changelog.
- Schedule quarterly reviews to update or retire outdated skills.